**Is JSON Schema something Anthropic invented for Claude tools? I'd rather not learn a vendor-only format.**

It isn't limited to Claude, and it isn't just an LLM concept either. JSON Schema is commonly used for data validation across many programming contexts, so what you learn applies outside AI work too.

With Claude tool use, including Claude on Amazon Bedrock, a JSON Schema describes one of your tool functions, the plain functions Claude can ask you to run. It tells Claude what arguments the function requires and helps it understand when and how to use the tool.

You don't have to write every schema by hand from scratch. Plenty of online tools can help you generate schemas.